**Q: I've been through the components of Claude's Regulatory Legal plugin, and `gap-surfacer` looks like shared plumbing for the gaps and comments commands. Is that a fair reading?**

That reading is right. The plugin's marketplace listing labels `gap-surfacer` as a reference skill and describes it as the shared gap- and comment-tracker framework backing two commands:

```
/regulatory-legal:gaps
/regulatory-legal:comments
```

The first command is the open gaps tracker, and the second reviews open comment periods on proposed rules. As the framework behind them, `gap-surfacer` tracks open policy gaps together with their remediation status. It also ingests gaps from policy-diff.